An accountant at a state archives office is reconciling Claude for government funds. The total reads $400,000.00 and the amount available is $100,000.00, yet he doubts the staff spent $300,000.

The **Used and expired** line, under the balance on the **Billing** page of the organization admin portal, explains the gap. It shows how much was used and how much expired unspent since credit was last added to the billing account, the funding pool that pays for the organization. His reads "$20,000.00 used (5%) · $280,000.00 expired". Those two amounts plus the balance add up to the total beside it. Both return to zero the next time credit is added, so they aren't lifetime figures. The balance shows only for organizations on self-managed seat tiers that manage the account or are alone on it.